**How many MCP servers does Claude Code connect at once on launch? Is it one number for everything?**

It is two numbers, split by server type. Local servers that use the stdio transport connect at most 3 at a time during startup, and `MCP_SERVER_CONNECTION_BATCH_SIZE` changes that maximum. Remote servers over HTTP or SSE connect up to 20 in parallel, controlled by `MCP_REMOTE_SERVER_CONNECTION_BATCH_SIZE`.

The names are easy to confuse: the variable without `REMOTE` in it is the one for local stdio servers. To change both for every Claude Code session, add them under `env` in `~/.claude/settings.json`:

```json
{
  "env": {
    "MCP_SERVER_CONNECTION_BATCH_SIZE": "5",
    "MCP_REMOTE_SERVER_CONNECTION_BATCH_SIZE": "10"
  }
}
```